### More than IDs?

*"Longtime `ant` user. I've only ever changed workspace and org IDs on my Claude CLI profiles and assumed that's all `ant profile set` handles. True?"*

It handles four further keys: `scope`, `client_id`, `base_url` and `console_url`. Together with `workspace_id` and `organization_id`, they make up the full writable set. The syntax is the same for each, key and value followed by `--profile`:

```bash
ant profile set base_url https://api.anthropic.com --profile other-ws
```

`base_url` is worth knowing about. With the latest version of `ant`, unless you pipe a key or token to the command, API requests made with `--profile` ignore `ANTHROPIC_BASE_URL`. They go to `--base-url` if you pass it, otherwise to the profile's `base_url`, and failing that to `https://api.anthropic.com`.